Seeing a count of 50 for a short question asked about a 200k-token cached document is expected on the Claude API, even though 200,050 tokens went in. The small number reflects only the tokens positioned after the last prompt cache breakpoint, and that is all the `input_tokens` field represents. Code that logs real input size has to add the tokens read from the cache and the tokens written to it:

```text
total_input_tokens = cache_read_input_tokens + cache_creation_input_tokens + input_tokens
```